The farewell email template at a grant-writing assistant company ends with a line inviting former customers to revoke all third-party permissions on their storage. A foundation that brought its own storage is about to receive it.

That line is wrong for a customer who used Enterprise Frontier Safeguards (EFS) on Claude Platform with a customer-held bucket. When the company deletes the foundation's user profile, it should have the foundation keep three things: the bucket, any key, and Anthropic's access to both. This holds even though archiving the linked workspace has already detached the bucket.

If the foundation wants to remove Anthropic's access, the company talks to its Anthropic account team before that happens. A corrected template asks the foundation to leave the bucket, key and access in place and to tell the company before changing them.